Homeowners like watching their project plan fill in line by line in a renovation-planning app. The team is moving off a Claude 4-series model and wants a shortlist of models that keep that live display working.

The display relies on fine-grained tool streaming, the Claude Platform feature that sends tool input unbuffered when a user-defined tool has `eager_input_streaming` set to `true` and the request streams. Beyond the 4-series, these models support it:

- Opus: `claude-opus-5`, `claude-opus-5-5`, `claude-opus-5-6`
- Sonnet: `claude-sonnet-5`, `claude-sonnet-5-5`, `claude-sonnet-5-6`
- Haiku: `claude-haiku-5-5`
- Fable: `claude-fable-5`, `claude-fable-5-1`, `claude-fable-5-2`
- Mythos: `claude-mythos-5`, `claude-mythos-5-1`, `claude-mythos-5-2`, `claude-mythos-preview`

Any of these fourteen can go on the shortlist. The app's guarded JSON parse should stay in place after the switch, because the streamed input remains unvalidated and can be partial or invalid.